**Q: Declared a second tool on my agent but haven't shipped the worker code for it. Now a session shows stop reason `requires_action`. Related?**

Very likely. In Claude Managed Agents (beta), a self-hosted sandbox worker answers only the tools registered with it. A custom tool that is declared on the agent, with no worker or client serving it, makes the session pause with `requires_action`.

The pause lasts until something posts the result, meaning a `user.custom_tool_result` event that matches the agent's `agent.custom_tool_use`. To have your worker serve the tool, add its implementation to the `tools` factory of `EnvironmentWorker` (`ToolsFunc` in Go) under the same name as the `custom` entry on the agent.